Restoring the hosts you removed is the last move when self-hosted Claude Managed Agents rolls back to a release that supports workload authorization grants (beta). The `wag` credential and authorization server hosts stay out until the earlier work is finished. That work starts with `agent_identity.wag` being set and missing or changed `wag` credentials being replaced through the steps for giving an agent access. If a restore took place, it also includes redoing post-backup deletions and stopping previously stopped agent access again.